**Program Status Protocol (OSC 7501) reports in Claude Code**

Program Status Protocol reports, also identified as OSC 7501, convey the status of a Claude Code session. Version 2.1.326 improved them so that they list background commands, monitors and MCP tasks. A session that is waiting on any of these now shows as working, where it used to show as done.